**Q: I expected my Claude usage report to have just two numbers, input and output. There are more. What does each one mean?**

The Messages Usage API, part of the Usage & Cost Admin API, separates input according to caching, so it has four key metrics:

- `uncached_input_tokens`: new input tokens, such as prompts and system messages.
- `output_tokens`: the tokens in Claude's responses.
- `cache_creation`: tokens cached for reuse.
- `cache_read_input_tokens`: previously cached tokens that were reused.

Only `output_tokens` describes output. The other three describe input, and the Claude Cookbook's Python example adds uncached input, cache creation and cache reads together when it needs total input tokens. Reading `uncached_input_tokens` alone leaves out whatever was written to or read from the cache.